Claude is Anthropic's family of large language models. Its newest members are Claude Fable 5.2, Claude Opus 5.6, Claude Sonnet 5.6 and Claude Haiku 5.5. Every current Claude model accepts text and images as input and produces text as output. Each one also works across multiple languages and supports tool use, so none of these four capabilities is reserved for one tier of the lineup.